**Create, List and Delete Message Batch endpoints**

`POST /v1/messages/batches` creates a Message Batch in the Claude API beta reference by sending a batch of Message creation requests. `GET /v1/messages/batches` lists all Message Batches within a Workspace, returning the most recently created batches first. `DELETE /v1/messages/batches/{message_batch_id}` deletes a Message Batch.

```
POST   /v1/messages/batches
GET    /v1/messages/batches
DELETE /v1/messages/batches/{message_batch_id}
```